Log storage at a smart-thermostat maker keeps filling with routine lines from the component that connects Claude to the firmware-release server. The operations developer wants to see only warnings and errors from it.

That component is `mcp-proxy` in the Claude Enterprise MCP tunnel stack, and its `log_level` field accepts `debug`, `info`, `warn` or `error`. Without the field, the level is `info`. On Docker Compose, the developer adds one line to `config/mcp-proxy.yaml`:

```yaml
log_level: warn
```

On Helm, the same line goes under `gateway.config` in `values.yaml`. In both cases a running install picks it up only after the change is applied. The company also sends outbound traffic through a forward proxy, but `log_level` doesn't configure it. Like the other proxy fields, it applies to `mcp-proxy`.